Stale thinking blocks can be discarded by the Claude API itself after the beta advisor tool is changed or taken out of `tools`, edits that invalidate the thinking already in the history and can otherwise lead to a 400 error. Applying the fix once is insufficient: it belongs on the request with the edit and on all requests that follow in that conversation. It is also a beta setting, enabled by the header `thinking-binding-controls-2026-08-01`. The setting is `thinking.block_binding.prefix_mismatch_behavior`, and the value to use is `"drop_block"`.